The status board at a small logistics firm shows green for every overnight agent run, yet one of last night's shipping summaries is missing. The developer who built it on the TypeScript Agent SDK colours a run green whenever the final message says `subtype: "success"`.

That test is incomplete. The final result message, `SDKResultMessage`, also carries the boolean `is_error`, and it is `true` on a `success` result when the turn ended in an error such as a failed API request. The `success` subtype alone therefore doesn't mean that the turn succeeded, and the board needs both checks.

```typescript
function succeeded(message: SDKResultMessage): boolean {
  return message.subtype === "success" && !message.is_error;
}
```

When a `success` result has `is_error: true`, the developer can also read `api_error_status`, which holds the HTTP status code if an API error terminated the conversation.